**Q: Our gateway has always redirected `http` to `https` for model requests. Will Claude Desktop keep following that after we update?**

No. For third-party (3P) deployments, Claude Desktop v20.24353.0 (2027-01-05) began showing an error when a gateway redirects model requests from `http` to `https`. The same error appears for a redirect to another host or another port.

Fix the address before you update. Set your provider's base URL, such as `inferenceGatewayBaseUrl`, to the final address, meaning the one where the redirect ends. In your case that's the `https` address, with the host and port that actually serve the model requests.